**Our Bedrock calls to Claude all go through application inference profiles. Can we keep that for customers moving to EFS?**

Not for those requests. With Enterprise Frontier Safeguards (EFS) on Amazon Bedrock, a platform gives each end customer a separate Bedrock project, and every EFS request must name it. Once a request names an end customer's project, an application inference profile can't be used with it.

Dropping the project ID is no workaround, because a request without a project can be served without EFS and raise no error. Change the EFS code path so it names the project and linked user profile and uses no application inference profile.